`CMA_INFERENCE__GATEWAY__STREAMING`, or `inference.gateway.streaming` in the settings file, applies to a self-hosted Claude Managed Agents server with `inference.provider: gateway`. When it is `true`, the server sends the format's streamed call, and replies arrive as the model produces them. The default is `true` for `anthropic-messages` and `false` for the other formats. For `bedrock-invoke`, the streamed call appends `-with-response-stream` to the URL. For `vertex-raw-predict`, it uses `:streamRawPredict` in place of `:rawPredict`, but `inference.gateway.url` keeps `:rawPredict`.

```yaml
inference:
  gateway:
    format: vertex-raw-predict
    url: "https://gateway.example.com/{model}:rawPredict"
    streaming: true
```